Results from web search and web fetch on the Claude API can be narrowed down before they enter Claude's context window. Claude does that work in the sandboxed code execution environment, and the behavior is called dynamic filtering. A developer might assume that a `code_execution` entry must be listed in `tools` to enable it. No such entry is needed for the filtering, because the API sets up the required code execution by itself.